**Q: I'm guessing the `/scaffold-commerce-agent` interview is a wizard that walks through one question at a time and won't move on until I answer each. Is that how it goes?**

It works differently. The command, part of the commerce-builder plugin in `anthropics/commerce-agents`, tells Claude to ask all twelve interview questions in one message. The answers come prefilled from the arguments you passed and from what is in the repo, and Claude says what it inferred. You may skip a question: it then takes its default, and that default is listed as an assumption when the plan is played back to you.

One question can come ahead of the rest. If your request leaves the role open (shopping agent, merchant agent, or both), Claude asks for the role first.